**Security scan of MCP skills: file types it can skip**

Anthropic's security scan checks skills that some connectors serve to Claude Code over the Model Context Protocol (MCP). The scan can skip certain files: images (PNG, JPEG, GIF, BMP, ICO, SVG), PDF documents, fonts (WOFF, WOFF2, TTF, EOT), audio and video (MP3, MP4, WAV, AVI, MOV), and common dependency lock files. A skill version that completes the scan may therefore include files of these kinds that were not examined.